**How Claude Code arranges mods on one event**

A mod in Claude Code reacts to events through hooks, which are JavaScript functions registered with `on(eventName, handler)`. Every hook receives the mods API as `$`, the event as `e`, and a function called `next`. When several mods handle the same event, their hooks form a single middleware chain. Calling `next` in one mod runs the following mod's hook, and the final `next` arrives at Claude Code's own behavior.

Position matters because the chain is nested. The first mod is the outermost one, so the event reaches it before any other mod and the result passes through it last. It also decides whether the mods after it run at all, since a hook that returns a result without calling `next` short-circuits the chain. The reverse isn't possible: a later mod has no way to keep an earlier mod from seeing the event.

Claude Code assigns positions according to where each mod comes from:

1. The built-in guard `sec-default@builtin`, when it loads, along with the mods that the organization lists in the `prependPlugins` setting, followed by any other mod that counts as the organization's and isn't named in the `appendPlugins` setting
2. The mods you install
3. The mods that the organization lists in `appendPlugins`
4. The other mods built into Claude Code

Two finer rules apply inside that order. Among the mods you install, a mod runs ahead of the mods named under `dependencies` in its manifest, so it sits outside them in the chain. Inside a single module, hooks run in the sequence in which `register` called `on`, which means the hook registered first runs first.